**The `mcp-tunnels-2026-06-22` header value in Terraform**

The value `mcp-tunnels-2026-06-22` goes out in the `anthropic-beta` header every time the Anthropic Terraform provider's MCP tunnel data source makes a request, so a configuration such as the one below need not list it. The provider's `betas` are included in that header too. To send still more values for one tunnel lookup, a configuration sets the optional `betas` argument (List of String) on the data source, `anthropic_beta_tunnel`.

```hcl
data "anthropic_beta_tunnel" "private" {
  tunnel_id = "tnl_..."
}
```